Silent refresh in Claude Desktop on third-party (3P) depends on a refresh token from the identity provider, so when the app sends access tokens it appends `offline_access` to the requested scopes by default. An authorization server may reject `offline_access` as an unknown scope. That rejection is the only reason to disable the behavior, and the server's own refresh-token scope then goes into `scopes`. The control is `appendOfflineAccess`, a boolean with default true in `inferenceIdpOidc`, available since version 2.7032.0.